`inferenceGatewayAuthScheme` is an enum MDM key that sets the gateway auth scheme in Claude Desktop. It was added in Claude Desktop v1.3036.0 on 2026-04-16 with four values: `auto`, `x-api-key`, `bearer` and `sso`. Plist or registry deployments use the MDM name, and local-file or bootstrap remote configuration uses the JSON field `authScheme`:

```json
{
  "inference": {
    "credential": {
      "authScheme": "<auto|x-api-key|bearer|sso>"
    }
  }
}
```